**Q: How do I set `effort` on Claude Haiku 4.5? I can't find where it goes.**

You can't, because Claude Haiku 4.5 has no `effort` parameter. Its thinking control is manual extended thinking, which you configure with `budget_tokens`. Claude Haiku 4.5 is the previous-generation Haiku and is still served, with a 200K-token context window and up to 64K output tokens.

If you specifically want `effort`, its successor Claude Haiku 5.5 supports levels from `low` through `max`, with `medium` as the default. The two controls don't overlap across these models: Claude Haiku 5.5 returns a 400 if a request sends `budget_tokens`, so you would drop that field when switching.